A developer building an internal dashboard wants a readable label for every kind of change to the company's security scan projects, and has been guessing the possible values from whatever has shown up so far. The full set is defined in the Compliance API. For `claude_code_security_scan_project_updated` activities returned by `GET /v1/compliance/activities`, the `action` field gives the state change applied to the Claude Code Security scan project named in `scan_project_id`. It has ten possible values: `"archived"`, `"billing_pause_lifted"`, `"created"`, `"migrated"`, `"paused"`, `"resumed"`, `"settings_updated"`, `"unarchived"`, `"unpaused"` and `"unspecified"`. His label map needs an entry for each one. `"resumed"` and `"unpaused"` are two separate values, so both belong in the map, along with `"unspecified"`.